**`/recap` runs only on your own input**

Claude Code's `/recap` command returns a summary only when the request is your own input. A request relayed from a Slack, Teams, or project thread, or sent by a cloud scheduled task or another program, gets a notice starting `/recap only runs when you ask for it yourself in this session` instead. Writing the relayed message yourself doesn't help, because Claude Code can't tell that it came from the person whose account runs the session. Before v2.1.332, the notice said `sent by a routine or another program`.